A graduate student in hydrology has just installed Claude Code to help clean up his flood-modeling scripts. He is looking for a settings file where his account details should go before he starts.

He can simply start the program, because Claude Code handles login on first launch. In the terminal he runs:

```bash
claude
```

Claude Code opens a browser window, and he logs in there. Once login completes, the terminal shows `Login successful` and prompts him to press `Enter` to continue.

The browser login is the normal first-launch behavior, but Claude Code can skip it in some cases. Two examples are an `ANTHROPIC_API_KEY` environment variable whose key the user approves when asked, and an earlier sign-in with `claude auth login` in the shell. The student has done neither, so he gets the browser window.